At a networking breakfast, a freelance copywriter heard about a deduction of up to a fifth that some business owners can take, and she wondered whether a sample estimate she had been following included it. The quarterly estimate example in the tax-season-organizer skill, from Anthropic's Small Business plugin, does not apply the QBI (qualified business income) deduction. It mentions the deduction only in its assumptions list:

```
- QBI deduction (up to 20%): not applied — could reduce federal tax significantly
```

The example's federal income tax estimate of USD 29,033 is adjusted net income of USD 131,968 times an assumed 22% bracket, with no QBI deduction taken. The wording is "up to 20%" and "could reduce", so no saving is promised. Because the list is headed "Assumptions — review with your accountant", the copywriter should raise the deduction in that review.